Working on a Windows recorder for engineering demos, Oleg has a class ready to receive images of a shared screen but cannot tell which object supplies them. In the Zoom Video SDK for Windows, the supplier is an `IZoomVideoSDKRawDataPipe*`, and it comes from the share action. A share action is the `IZoomVideoSDKShareAction*` passed to `onUserShareStatusChanged`; it represents one specific share stream, which matters because a user can have several active shares at once.

The Zoom plugin's screen-share example in `anthropics/knowledge-work-plugins` fetches the pipe with `getSharePipe()` and returns without subscribing if the result is null:

```cpp
IZoomVideoSDKRawDataPipe* sharePipe = pShareAction->getSharePipe();
if (!sharePipe) {
    return;
}
```

Oleg passes the `pShareAction` from his callback into this code, and only with a non-null pipe does he go on to create a delegate and call `subscribe`.